**Filling rollback thresholds from current baselines**

A deploy checklist's rollback triggers contain blank thresholds, such as "Error rate exceeds [X]%" and "P50 latency exceeds [X]ms". When a monitoring connector is available, Claude is instructed to pre-fill such thresholds using current baselines, and also to set up a watch on metrics for after the deploy. These instructions come from the `/deploy-checklist` skill, which belongs to the Engineering plugin in Anthropic's knowledge-work-plugins repository on GitHub.